**Briefing: Claude's monthly recap reaches the phone apps**

Anthropic announced in its Claude changelog that the monthly recap had become generally available. The recap shows a person how they work with Claude each month. With this release it could be opened in the Claude iPhone and Android apps as well as on the web, and the changelog filed the entry under the Mobile surface and the Individual account type.

**What it looks like.** The image accompanying the announcement shows the recap on a phone. It displays a headline for the month, the most active day, and the peak hour.

**Who can use it.** Two conditions apply together. The account must be on the Free, Pro, Max, or Ultra plan, and memory must be turned on. Team and Enterprise plans do not have the recap.

**Where to find it.** On a phone, the recap opens in the iPhone or Android app. On the web, in the new Settings layout, the path is Settings > Wellbeing > Reflect.

**A caveat on timing.** General availability did not mean every account had the recap at once. Anthropic said the feature was still rolling out, so it might not yet be on every account. A Pro subscriber with memory turned on could therefore meet both conditions and still not see it at the time of the announcement.